Automation that rotates credentials across every Claude Tag Bundle in an organization needs to allow for Bundles beyond its reach. Changes to some of them happen in claude.ai alone, and the one attached by an on-call setup is an example. The Claude Tag API, which is in beta and offered only to Claude Enterprise organizations, can't modify these, and they are called Bundles that the API can't change.